**Q: New here. I keep reading about "Developer API keys", but I can't find anything with that name in the Claude Console. Where are they, and are admin keys in the same place?**

You've probably already seen them under a shorter label. In the Claude Console, a Developer API key (the kind that works with APIs that call Claude, such as Messages) is just called an "API key", and these keys are listed on the **API keys** page. Admin keys have their own location. A Console Admin API key, which manages the organization and can't call Claude, is created on the Admin keys page at `platform.claude.com/keys/admin-keys`. So the **API keys** page is for calling Claude, and the Admin keys page is for administration.